**Found by address or found by variable name**

Some secrets belong to an MCP (Model Context Protocol) server at a known address, and others belong to a program that looks up an environment variable. Claude Managed Agents keeps both kinds in a vault, where Anthropic manages them for you, but indexes them differently. A secret tied to a server address is an MCP credential of type `mcp_oauth` or `static_bearer`, located through `mcp_server_url`. A secret tied to a variable is an `environment_variable` credential, located through `secret_name`, which holds the env var name.